An operating partner has a long list of reasons to buy a company and many ideas for improving it, and must fit the argument into the committee paper without sprawling. The ic-memo skill in Anthropic's `anthropics/financial-services` GitHub repository gives this argument 1 page: section V, Investment Thesis, of its investment committee memo format.

The page has three components. It first explains why the investment is attractive, in 3-5 pillars. It then lists the value creation levers, which the skill names as organic growth, margin expansion, M&A (mergers and acquisitions) and multiple expansion. Last, it sets out the 100-day priorities. The operating partner would need to condense the reasons into no more than five pillars, sort the improvement ideas under the levers, and pick out what belongs among the 100-day priorities.